"Claude Code for Financial Services: Learn from Boris Cherny, Head of Claude Code" is a webinar available on demand on claude.com. Its page describes it as a hands-on session built for engineering teams in the financial services industry, abbreviated FSI. The stated target audience is "Technical teams looking to deepen their Claude Code deployments."